**Two retries isn't the number I want. Is that a per-call argument, an env var, or what? (Java, Claude API)**

In the Anthropic Java SDK you set it on the client builder with `maxRetries`. This client allows four retries in place of the default two:

```java
import com.anthropic.client.AnthropicClient;
import com.anthropic.client.okhttp.AnthropicOkHttpClient;

AnthropicClient client = AnthropicOkHttpClient.builder()
    .fromEnv()
    .maxRetries(4)
    .build();
```

The number controls how many times the SDK repeats a request that failed in a retryable way: a connection error, a timeout, a 408, 409 or 429, or a 5xx server error. Place the call in the builder chain before `build()`.